**Arguments for a kitchen display's morning briefing**

A kitchen smart display reads out a share price and the weather each morning. Its developer has been listing the arguments for both functions in a paragraph of prose.

On the Claude API, a user-defined tool declares its expected parameters in `input_schema`, a JSON Schema object. The price lookup needs one mandatory string:

```json
{"type": "object", "properties": {"ticker": {"type": "string", "description": "The stock ticker symbol, e.g. AAPL for Apple Inc."}}, "required": ["ticker"]}
```

The `get_weather` tool adds an optional value:

```json
{
  "type": "object",
  "properties": {
    "location": {"type": "string", "description": "The city and state, e.g. San Francisco, CA"},
    "unit": {"type": "string", "enum": ["celsius", "fahrenheit"], "description": "The unit of temperature, either 'celsius' or 'fahrenheit'"}
  },
  "required": ["location"]
}
```

Since `required` lists only `location`, a call may omit `unit`. When `unit` is present, its `enum` restricts it to `celsius` or `fahrenheit`. Each schema sits beside the tool's `name` and `description`.